The token that opens a university's settings server changes regularly, and Tomás, the lab's systems engineer, edits every machine's Claude Desktop configuration by hand each time. He would prefer that a small program supply the current value.

In Claude Desktop on third-party (3P) deployments, `bootstrapHeadersHelper` ("Bootstrap headers helper script", since version 1.32885.1) does this for the bootstrap fetch, the request that downloads settings from `bootstrapUrl`. The key is a string holding the absolute path to an executable that prints a JSON object of request headers:

```json
{"Authorization": "Bearer …"}
```

The app runs the script with no arguments and reuses its output for a few minutes, so a new token may not be picked up at once. The output is merged over the static headers in `bootstrapHeaders`, and the helper's value wins where both name the same header. Tomás sets the key in an MDM profile or the local configuration file.